A board-meeting summarizer packs stacks of minutes into each request. The developer expects an upfront error whenever the material plus the output limit is too big, and has written a handler only for that. No error arrives, but some summaries stop short.

When input plus `max_tokens` is larger than the context window, the Claude API accepts the request. Generation proceeds, and if it reaches the limit it stops with a `stop_reason` of `model_context_window_exceeded`. The handler should check the response for that value instead of waiting for a rejection in this case.

Thinking adds to the pressure, since both the current request's thinking and any kept earlier thinking use the window. To see the squeeze coming, the developer can use token counting, which measures a conversation before it is sent.